**Q: I figured I could inspect a thread's `agent` field to see whether a workflow spawned it. Some have `type: "inline"` with no `id`, while others look like normal delegated threads. What's going on?**

Claude Managed Agents dynamic workflows (beta) produce two shapes.

For an agent listed in `workflows.predefined_agents`, the thread's `agent` is that agent's snapshot, just as on the thread of a roster agent (one the coordinator delegates to). Only `workflow_run_id` tells it from a delegated thread.

For an inline agent, one the workflow defines itself, `agent` has `type: "inline"` and shows the `name`, `description` and `system` that the workflow gave it. Its other fields are what the agent runs with. It has no `id`, `version` or `multiagent`.

Use `workflow_run_id` for your check.